Code review at a warehouse-scanner vendor has stalled on forty lines of Java that track cursors while collecting every Claude machine identity. The reviewer suspects that the library already does this.

It does. Those identities are Workload Identity Federation (WIF) service accounts, and the Claude Admin API lists them, along with federation issuers and federation rules, in pages. Anthropic's SDKs fetch further pages on demand during iteration, and so does the `ant` CLI. In Java the form is `autoPager()`. The other SDKs use `for` in Python, `for await` in TypeScript, `ListAutoPaging()` in Go, `Paginate()` in C#, `auto_paging_each` in Ruby, `pagingEachItem()` in PHP and `auto_pager()` in Rust.

The Python version shows how little remains, given an `org:admin` OAuth token in `ANTHROPIC_AUTH_TOKEN`:

```python
client = anthropic.Anthropic()

for service_account in client.organization.service_accounts.list(limit=20):
    print(f"{service_account.id}: {service_account.name}")
```

Here `limit` is the page size.